**Claude Sonnet 5.6 limits, input types and knowledge cutoff**

*Sonnet 5.6: context size? Output cap? Images? How recent is its knowledge?*

The context window of Claude Sonnet 5.6 (`claude-sonnet-5-6`) is 1M tokens. Its maximum output is 128K tokens, which is the limit on the synchronous Messages API. The model accepts text and images as input and produces text as output, so it can read a picture you send, but its reply is text.

Two cutoff dates are published for Claude Sonnet 5.6, and they coincide. The reliable knowledge cutoff, the date through which the model's knowledge is most extensive and reliable, is October 2026. The training data cutoff is October 2026 as well.